# How to add and remove an AppArmor profile for bubblewrap (Claude Code on Ubuntu)

Claude Code's Bash sandboxing, which limits where Claude's shell commands can write and which hosts they can reach, needs the `bubblewrap` package on Linux. On Ubuntu, add an AppArmor profile when AppArmor stops bubblewrap, or when sandboxed commands fail with `apply-seccomp: write /proc/self/setgroups`.

**Warning:** the profile is not limited to Claude Code. Until you remove it, other programs can also use bubblewrap to bypass Ubuntu's security restriction on user namespaces.

## Add the profile

1. In a terminal, create a profile that allows user namespaces for `/usr/bin/bwrap`:

```bash
sudo tee /etc/apparmor.d/bwrap > /dev/null <<'EOF'
abi <abi/4.0>,
include <tunables/global>

profile bwrap /usr/bin/bwrap flags=(unconfined) {
  userns,
  include if exists <local/bwrap>
}
EOF
```

2. Check whether Ubuntu's own profile, `/etc/apparmor.d/bwrap-userns-restrict`, exists. It does on Ubuntu 26.04. If it is present, disable it so that it can't override the profile you wrote:

```bash
sudo ln -s /etc/apparmor.d/bwrap-userns-restrict /etc/apparmor.d/disable/
```

3. Load your profile, then restart Claude Code:

```bash
sudo systemctl reload apparmor
```

## Remove the profile

One command deletes your profile and, if you disabled Ubuntu's profile in step 2, removes the link that disabled it:

```bash
sudo rm -f /etc/apparmor.d/bwrap /etc/apparmor.d/disable/bwrap-userns-restrict
```

Restart your computer after running it.